**An `xoxp-` token needs a home (Managed Agents vaults, Ruby)**

Slack has issued an OAuth access token, and an agent in Claude Managed Agents is meant to use Slack's MCP server with it. The token belongs in a vault, which is a credential store that sessions attach. Ruby code describes the token in an `auth` hash typed `"mcp_oauth"`, gives the credential a display name, and passes both with the vault's ID to `client.beta.vaults.credentials.create`.

```ruby
auth = {
  type: "mcp_oauth",
  mcp_server_url: "https://mcp.slack.com/mcp",
  access_token: "xoxp-...",
  expires_at: "2026-04-15T00:00:00Z",
  refresh: {
    token_endpoint: "https://slack.com/api/oauth.v2.access",
    client_id: "1234567890.0987654321",
    scope: "channels:read chat:write",
    refresh_token: "xoxe-1-...",
    token_endpoint_auth: {type: "client_secret_post", client_secret: "abc123..."}
  }
}

credential = client.beta.vaults.credentials.create(
  vault.id, display_name: "Alice's Slack", auth: auth
)
```